**Code review: a chat handler with a changing thinking budget (Python SDK)**

This handler calls Claude Haiku 4.5 on the Messages API with extended thinking, the deprecated setting that assigns a thinking token budget per request. The application caches the conversation's messages.

```python
response = client.messages.create(
    model="claude-haiku-4-5",
    max_tokens=16000,
    thinking={"type": "enabled", "budget_tokens": 500 * turn_number},
    messages=messages,
)
print(response.content[0].text)
```

**The early budgets are too small.** Turns one and two give 500 and 1,000 tokens, and the minimum is 1,024.

**The late budgets are too large.** At turn 32 the budget reaches 16,000 and equals `max_tokens`. It must stay below `max_tokens` so that the answer has room.

**The budget varies.** Every change between requests makes cached messages miss. One conversation should have one budget.

**The output handling ignores block types.** The content includes thinking blocks as well as text blocks, so check `block.type` and read the matching field.

```python
response = client.messages.create(
    model="claude-haiku-4-5",
    max_tokens=16000,
    thinking={"type": "enabled", "budget_tokens": 10000},
    messages=messages,
)

for block in response.content:
    match block.type:
        case "thinking":
            print(f"Thinking: {block.thinking}\n")
        case "text":
            print(f"Answer: {block.text}")
```

**A note on the proposed follow-up.** The author suggested pre-warming the cache before the first user turn. Cache pre-warming does not work with extended thinking, because a request with `max_tokens` set to 0 is not allowed a budget. Drop that item while this handler uses `budget_tokens`.